Between clinical rotations, a nursing instructor has a short break and a vague sense that her AI skills class needs a plan. She cannot yet say which way of teaching would suit her students.

"Mapping Your Teaching Context" is built for this stage. It is an exercise in Lesson 1 of Claude Academy's course on teaching AI Fluency, with an estimated time of 10 minutes. The educator holds a conversation with Claude or any other preferred AI assistant to establish the teaching context and explore how each approach to teaching the AI Fluency Framework (linear, non-linear, focused or two-loops) might work for the students. The instructor would ask the AI what makes her context unique, then discuss her students' likely strengths and challenges, what success would look like after her instruction, and the resources and support systems available.